**My filter for custom Skills compares `source` to `"custom"`. That string check should survive leaving the Skills beta, shouldn't it?**

It won't. With the `skills-2025-10-02` header, the Claude Skills API returns `source` as a string, `"custom"` or `"anthropic"`. Without the header, `source` is an object, so your filter must read `source.type`:

```json
{"type": "custom"}
```

Two other fields change names in the same move. The Skill label is `display_name` rather than `display_title`, and the pointer to the newest version is `latest_version_id` rather than `latest_version`. The pointer's value changes too: it was an epoch-microsecond string such as `"1759178010641129"`, and it is now a version ID such as `"skver_01AbCdEfGhIjKlMnOpQrStUv"`. Search your code for all three fields before removing the header.